**Version, client info and capabilities all ride in `_meta` in stateless MCP. Why can't I find the client's roots there too?**

They were left out on purpose. SEP-2575, the Model Context Protocol proposal created 2025-06-18, did not make roots a per-request `_meta` field. A server that needs them MUST ask through `ListRootsRequest`, part of MRTR, the SEP-2322 mechanism that embeds server-to-client interactions inline in responses.

Root lists can be large, and attaching one to every request would be wasteful. Fetching them on demand fits the proposal's "pay as you go" principle, under which overhead appears only where the functionality is actually required. SEP-2575 is preserved as a historical record, so check the current MCP specification for later changes.